**Step 3 of skill-creator: running `init_skill.py`**

`init_skill.py` is the script that Anthropic's skill-creator skill (financial-analysis plugin, financial-services repository) tells Claude to always run when creating a new skill from scratch. Running it is Step 3, "Initializing the Skill." The step is skipped only if the skill being developed already exists and needs iteration or packaging, in which case work continues at the next step. The usage is:

```bash
scripts/init_skill.py <skill-name> --path <output-directory>
```